**Q: I've written my desktop driver class for the Anthropic Python SDK. How do I hand it to the tool runner, and will the runner clean it up when the loop ends?**

Pass the driver instance, your subclass of `BetaAbstractComputerToolset20260801`, in the `tools` list of the beta tool runner. The runner never closes the desktop, so closing it is your job, and a `with` block does it for you.

```py
from anthropic import Anthropic
from my_desktop import MyDesktop, confirm

with MyDesktop(backend, confirm=confirm) as desktop:
    runner = Anthropic().beta.messages.tool_runner(
        model="claude-sonnet-5-6",
        max_tokens=1024,
        tools=[desktop],
        messages=[{"role": "user", "content": "Open the calculator and compute 17 * 23."}],
    )
    for message in runner:
        print(message)
```

Here `backend` is your own connection to the desktop, and `confirm` is your approval function, which is asked before each call runs.